Some users sign in to an app through Sign in with Claude (beta) and leave no lasting link, called a sign-in connection, behind them. What decides the outcome is whether the user approved offline access, which allows the app to keep its access. Only with that approval does Anthropic create the connection, which then owns the tokens issued at that sign-in along with those from each refresh.